**Keeping Claude Desktop settings when leaving a managed profile**

Any Claude Desktop setting an organization depends on has to be set again during a migration, since the old profile's configuration gets replaced by what the Enterprise Admin Console holds. The starting point is an import of the configuration file in use today. Where groups need different values, for example one group with a setting on and another with it off, the place for those differences is permission policies.